**Organization controls for plugins and marketplaces**

An organization can attach its own context to the trust warning that appears before a Claude Code plugin is installed by using `pluginTrustMessage` in managed settings. Matching file or directory marketplace sources by regex, next to the `hostPattern` restrictions, is handled by `pathPattern` inside `strictKnownMarketplaces`. Team plan OAuth users, not only Enterprise ones, also began to have policy limits such as remote control restrictions fetched. All of these changes came with Claude Code 2.1.69.